The browser use tool, identified as `browser_toolset_20260801`, is for tasks that take place inside webpages. Claude Haiku 5.5 supports it and Claude Haiku 4.5 does not, so it becomes an option after migrating Messages API code to the newer model. Its identifier differs from that of the computer use toolset for Claude Haiku 5.5, which is `computer_toolset_20260801`.